A Ruby application that uses Claude through the Google managed offering on Google Cloud can rely on the Anthropic Ruby SDK, which supports that platform. The platform's full name is Claude Models on Google Cloud (Google managed), and the gem needed for it is `googleauth`. The client class to use there is `Anthropic::VertexClient`.